**Why some usage starts out without a project**

A session that runs for a while and is added to a project later can leave its earlier usage with no project attached at the time it occurred. The same can happen in certain session types, for example a Cowork session begun on claude.ai, or a chat in Chat and Cowork unified, which puts Cowork's features inside claude.ai chat. This is unassigned usage in the beta project reports of Claude Platform's Usage and Cost Analytics API (`analytics-usage-cost-2026-08-24`). Assigned usage behaves differently: once it occurs under a project, reports keep it there.